The Admin API, which manages members, invites and workspaces, requires an organization. An individual Claude Console account has no way to create an Admin API key, so its owner has to set up an organization before using the API. Being in an organization is only the first requirement. The person who creates a Console Admin API key must also hold the admin role in that Claude Console organization.